A technical lead at a small hardware firm has to pick a language model for a product that watches people work with their hands. The camera view is often blocked and users talk while they act. She wants to see what criteria another team used in similar conditions.

Gambit Robotics faced this choice for its AI kitchen device. Anthropic's case study says Gambit evaluated several AI models before choosing Claude for its core product, and that the deciding factors were reasoning, context and tone. Cooking involves partial camera views, occlusions (objects blocking the view), heat changes and users talking mid-action. Gambit needed a model that could reason through that ambiguity without hallucinating or over-correcting. It also needed the model to hold an entire cooking session in memory.